**Credential types accepted by a Claude Managed Agents vault**

`mcp_oauth`, `static_bearer` and `environment_variable` are the three types a credential can have in a Claude Managed Agents vault, the store where Anthropic manages secrets for you. Each type has its own key:

| Type | Meant for | Keyed by |
|---|---|---|
| `mcp_oauth` | MCP (Model Context Protocol) servers | `mcp_server_url` |
| `static_bearer` | MCP servers | `mcp_server_url` |
| `environment_variable` | Services that read a secret from an environment variable | `secret_name` |

The value of `secret_name` is the name of the environment variable.